**Plugin size limits under skill scanning in Claude Desktop on 3P**

Skill scanning covers uploaded plugins in Claude Desktop on third-party (3P) 20.10192.0 or later, and it limits their size while it is on. The app doesn't save a plugin with more than 3.2 MB of text. Before 20.12914.0, that limit is 1 MB, or 400 KB if the model list has no model that allows larger skills (Claude Opus 5.6, Opus 5.5, Sonnet 5.6 or Sonnet 5.5). A single text file of about 1 MB or more is also refused, and the threshold is about 400 KB without such a model.